**Settings > Config** is the path to the tenant-level Config page in the Claude for Government admin portal, provided the portal is showing the tenant view. A tenant administrator who follows that path arrives at the page for tenant-wide defaults, setting locks and previews of changes. The view matters because the same menu path, followed after selecting **Switch to org view** and choosing an organization, opens that single organization's Config page instead.